Claude for Word can be asked to proofread the document open in Microsoft Word. The example prompt is "Proofread for spelling, grammar, and punctuation," one of the requests in the document QA and consistency use case. The add-in is generally available to Pro, Max, Team, and Enterprise plans. With tracked changes mode on, each edit becomes a revision in Word's native review pane, and you should review it before accepting it.